**I'm the approver and I want to tighten an exit criterion. Do I tell Claude in chat or change the file?**

Change the file. With the code-modernization plugin, you steer execution by editing `MODERNIZATION_BRIEF.md`: an edited criterion is honored and a chat message is not. The build commands read the brief and treat its criteria as binding. They may tick a box or add a note, but they never reword a criterion, and any change they propose goes on a `Proposed revision:` line for you.

When you edit, follow the modernize-brief command's rule that criteria are checkable conditions, never states. "All P0 rules in Phase 1 proven equivalent" is a criterion, while "P0 rules proven" is a claim. P0 rules are those the system's core purpose depends on, or that are costly if wrong.